Choosing the workspace for Claude API calls from Rust can happen per request or per client, and it is needed when the key isn't scoped to one workspace. Per request, Anthropic's beta Rust SDK offers `.workspace_id("wrkspc_...")` on the params, set on every request. Per client, build it with a default header:

```rust
anthropic::ClientBuilder::from_env().default_header("anthropic-workspace-id", id).build()?
```

Keep a client built this way away from Admin API calls, since that API refuses `anthropic-workspace-id`.